Whenever the catalogue database times out, a public library's reservation assistant dies with a stack trace, and a search that finds nothing produces an empty string the developer is unsure how to return.

Claude Managed Agents receives the output of a custom tool (one your code executes) as a `user.custom_tool_result` event. The reference Python loop reports failures through that same event and keeps running:

```python
is_error = False
try:
    text = await call_tool(call.name, call.input)
except Exception as error:
    text, is_error = f"Tool failed: {error}", True
await send({
    "type": "user.custom_tool_result",
    "custom_tool_use_id": call.id,
    "content": [{"type": "text", "text": text or "(no output)"}],
    "is_error": is_error,
})
```

An exception becomes `Tool failed: ...` with `is_error` True, and empty text becomes `(no output)`. `call_tool` is your async dispatcher, `call.id` identifies the tool-use event, and `send` wraps the beta method `sessions.events.send`.